CKEditor 5 has a plugin listed in the Claude marketplace at claude.com/marketplace/plugins. Its description reads: "Install, configure, and integrate CKEditor 5 (free and premium) in any JavaScript project." The listing thus names three tasks, covers both the free and premium offerings of CKEditor 5, and claims applicability to any project written in JavaScript.